A buyer at a machine shop is about to ask three suppliers to price a bracket. The drawing in the shared library shows one revision letter, and the part record in the company's business system shows another. He wonders whether he can carry on and sort it out later.

The `supplier-quote-request` skill in the Claude for Manufacturing plugin treats this revision mismatch as the first of its two hard stops, meaning conditions that block the work. Its rule reads: "The revision in the document library must match the revision on the ERP item master. When they disagree, stop." The item master is the ERP's record for the part. The skill tells Claude to halt and report the disagreement, because sending a supplier the wrong revision is the expensive error that the skill exists to prevent. The buyer's request waits until document control confirms which revision applies.